Priya maintains a mobile app, and the instructions file she keeps for Claude has turned into a dumping ground. Every note she has ever written sits in it, and she can no longer skim it to find anything. She wants help reviewing what is there and reshaping it.

Claude Md Composer, a plugin listed in the Claude marketplace, addresses this. It audits, composes, and refactors CLAUDE.md files, which its listing also calls memory files. The approach it follows is named the "recipe book, not filing cabinet" pattern, and the stated aim is to keep memory files scannable, token-lean, and organized. For Priya, auditing covers the review and refactoring covers the reshaping. To get the plugin, she opens its marketplace page and selects "Add to Claude".